**Q: Validation rejects my plugin's language server entry. I wrote `"command": "gopls serve"` and added a `"notes"` field for my teammates. What does Claude Code object to?**

Both are problems. Each server config under `lspServers` in a Claude Code plugin is a strict object, so an unknown key such as `notes` fails validation. Also, `command` names the language server binary and can't contain spaces unless its value starts with `/`. Arguments belong in `args`.

Two fields are required: `command` and `extensionToLanguage`. The second maps file extensions to LSP language IDs, needs at least one entry, and uses keys that start with a dot, such as `".go"`. A valid config for your server looks like this:

```json
{
  "command": "gopls",
  "args": ["serve"],
  "extensionToLanguage": { ".go": "go" }
}
```